An IT administrator at a school district sees that a channel's standing guidance for Claude in Slack changed overnight, though no admin touched it. A teacher made the edit.

That is the default in Claude Tag: anyone in a channel who is also a member of the Claude organization can edit that channel's instructions from the **Configure** link in Claude's reply footer.

The **Channel member edits** setting controls this. To reach it, open `claude.ai/admin-settings/claude-tag`, go to the **Channels** tab under **Claude's access**, and open the **Slack** page, a workspace's page or a channel's page. On that page's **Advanced** tab, the setting sits under **Channels**. Choosing **Block** stops members from changing the instructions, although a channel manager can still edit them in a channel assigned to them.